**Before I flip on IP allowlisting for our Claude organization, is there anything to check? We filled in the ranges a while ago.**

Read the list again, range by range. During the time an organization's IP allowlist is off, a stolen credential can rewrite the list from any address. Whatever it saved is what gets enforced once someone turns the allowlist on.

The Admin API (beta, `admin-ip-allowlist-2026-10-22`) shows the current contents. In the Python SDK, which sends the beta header for you:

```python
client = anthropic.Anthropic()

allowlist = client.beta.organization.ip_allowlist.retrieve()

print(f"ranges: {', '.join(allowlist.ip_ranges)}")
```

Confirm that you recognize each entry. The switch itself is in the Claude Console or claude.ai settings, where someone who manages the allowlist, such as an admin or owner, turns it on. The API can't do that.